**Pay benchmarking sources for the knowledge-work-plugins HR plugin: anything built in?**

Nothing is built in. Compensation data is one of the connector categories in the `human-resources` plugin from Anthropic's knowledge-work-plugins repository, and its placeholder in plugin files is `~~compensation data`. The plugin includes no MCP server for that category. It lists three options: Pave, Radford and Levels.fyi. Since the placeholder means whatever tool the user connects in the category, and any MCP server in the category works, the compensation data connection is one you add yourself.